**Must the database host be written inside the connection string?**

*Our self-hosted Claude Managed Agents strings omit the host because we export `PGHOST`. Will the upgraded server accept that? Any similar checks I should run?*

`PGHOST` is accepted. Whichever release you upgrade from, the server starts only if the host is named in the string, in its PostgreSQL service file, or in `PGHOST`.

Two related rules also decide whether it starts. Give either a single port or one port for each host. And in a URL, the query (the part after `?`) must not give a different user, password, host, port, or database from the rest of the URL. Where the two disagree, keep the query's value and delete the other.